**Letting EFS use your Cloud KMS key in each region**

Access to a platform's own key is granted region by region when it offers Claude on Google Cloud with Enterprise Frontier Safeguards (EFS, beta). Every region the key serves needs two roles, `roles/cloudkms.cryptoKeyEncrypterDecrypter` and `roles/cloudkms.viewer`. They go to the EFS key service, whose address contains `ar-us`, `ar-eu`, or `ar-global`. The command that grants them is `gcloud kms keys add-iam-policy-binding`, shown here for a key serving `us` and `eu`:

```bash
for R in ar-us ar-eu; do
  for ROLE in roles/cloudkms.cryptoKeyEncrypterDecrypter roles/cloudkms.viewer; do
    gcloud kms keys add-iam-policy-binding KEY \
      --project=KEY_PROJECT_ID --keyring=KEY_RING --location=LOCATION \
      --member="serviceAccount:cmek-service@pinnacle-antfort-${R}.iam.gserviceaccount.com" \
      --role="$ROLE"
  done
done
```